**`message["content"]` and variable `role` values: type-check-only changes in Python SDK v2**

`message["content"]` on a `BetaMessageParam` is reported by pyright in the Anthropic Python SDK v2, because `content` is optional in `BetaSystemMessageParam`. Use `message.get("content")`, or confirm first that `message["role"]` is not `"system"`. A dict whose `role` variable can hold several roles matches no union member either, so branch per role:

```python
def to_message(role: Literal["user", "assistant"], text: str) -> MessageParam:
    if role == "user":
        return {"role": "user", "content": text}
    return {"role": "assistant", "content": text}
```

Both issues affect type checking only.